**Okay, so say I've got the Chrome DevTools plugin for Claude. What do I actually type to get it doing something?**

You ask Claude to interact with your running application in Chrome, using ordinary language. The Claude marketplace listing for the Chrome DevTools plugin (chrome-devtools-mcp) suggests prompts such as "Open my app at localhost:3000 and click the login button", which drives the browser through an interaction. Another example, "Take a screenshot of the homepage on a mobile viewport", captures the page at a mobile size. For debugging, the listing offers "Check the console for errors after submitting the form".